**Anti-refusal prefill is no longer needed**

Anti-refusal prefill meant writing the start of Claude's assistant message to steer around an unnecessary refusal. Claude 4.6 and later models and Claude Mythos Preview do not accept prefill on the last assistant turn, and the Claude API responds with a 400 error. The migration is small: Claude is now much better at refusing appropriately, so clear prompting within the `user` message, with no prefill, should be sufficient.